**Claude Code before v2.1.309: the Git Bash hook error**

Claude Code versions earlier than v2.1.309 used different wording when a command hook failed and blocked an action on Windows without Git Bash. The message read:

```text
blocking because Git Bash wasn't found and this hook doesn't set "shell" to "powershell", so only exit code 0 or 2 counts as its verdict.
```

From v2.1.309 the text is `blocking because Git Bash wasn't found, so only exit code 0 or 2 counts as this hook's verdict.` The message concerns hooks on `PreToolUse`, `PermissionRequest`, and `PreSkillShellCommand`.